`gsutil` doesn't work on the hosts in a Google Cloud connection's **Allowed hosts** in Claude Tag's federated agent access. Its requests fail with a `401` error (current behavior, may change). Have Claude use `gcloud storage` instead. One limit of the replacement is that `gcloud storage` can't read objects in folders if the connection has **Path prefixes** for the Cloud Storage host; those objects need the XML API.